**When one resume isn't enough to finish a Claude turn**

Output that is big relative to the server timeout or to `max_tokens` may need several follow-up requests on the Claude API before the turn ends. Each follow-up can stop with another pause and a fresh token. The application responds by repeating the step: it includes the newly returned blocks and passes along the latest token. Code that resumes by hand should allow for this loop when using the Resumable Messages beta.